`category` is the marker Claude puts in the reply text of a non-interactive `claude -p` run of Claude Code's `/code-review`, with text or JSON output, on certain findings that escape the default filter. From v2.1.347, such runs below `max` effort on Fable models and Claude Opus 5.5 or later hide nits (minor issues) and pre-existing bugs. One that Claude still reports as a security problem carries the `category` value `security`. One reported because it violates `REVIEW.md`, a repository file the review follows, carries the value `review-md`.